**Which value wins when a field is set twice?**

If a Claude API request field appears both on the `ant` command line and in the JSON or YAML body supplied on standard input, the command-line value is the one sent. Everything else in the body still goes out, even nested fields that match no flag.

```bash
ant beta:agents create --name "My Agent" < body.json
```

Here any `name` inside `body.json` gives way to `My Agent` for the new agent, a beta resource. The behavior comes from the CLI merging the stdin document with flags, with flags given precedence.